**A teammate says we can't ship cache diagnostics to production because it's a beta feature. Is that still the case?**

That was true until September 23, 2026, when cache diagnostics came out of beta on the Claude API. From that date it no longer required the `cache-diagnosis-2026-04-07` beta header. The switch that matters is in the request body: a Messages request opts in by including the `diagnostics` object. If some of your services still send the old header, you can remove it whenever convenient, because requests that carry it work as they did before. For new code, leave the header out and add `diagnostics` to each request you want covered.